**What the webhook host needs to serve on port 8080**

Verifying webhooks with `client.beta.webhooks.unwrap()` depends on `standardwebhooks`, a package required on the webhook host alone in the claude-quickstarts Daytona demo. It is part of that host's install line:

```sh
pip install fastapi uvicorn daytona-sdk standardwebhooks 'anthropic>=2.0.0,<3'
```

Before starting, export `DAYTONA_API_KEY`, `DAYTONA_API_URL`, `ANTHROPIC_ENVIRONMENT_ID`, `ANTHROPIC_ENVIRONMENT_KEY` and `ANTHROPIC_WEBHOOK_SECRET`. Then launch the server:

```sh
uvicorn daytona_webhook:app --host 0.0.0.0 --port 8080
```

The process now running is the demo's orchestrator, `daytona_webhook.py`.